A product manager at a phone carrier wants to show her team what an assistant on their shop site could do for a customer choosing a plan, and she needs something that runs without touching real accounts. The telecom example in Anthropic's GitHub repository anthropics/commerce-agents fits. It lives in `examples/telecom` and models a demo carrier called ACME Mobile, built on fixture data. Both of the repository's agents, the shopping agent and the merchant agent, run over one carrier catalog.

On the customer side, the storefront does four things. It compares plans in a matrix, answers upgrade questions from the signed-in account, shows a plan's service facts before that plan goes in the cart, and stages checkout. She can start it from the repository with:

```bash
python scripts/run_demo.py telecom
```